**Q: We run the same request code against two Claude models and leave effort out of both. A teammate says that comparison isn't apples to apples. Is she right?**

She is. Default effort levels differ between Claude models, so two requests that omit the setting may be running at different levels. Effort determines how many tokens the model spends on thinking, text and tool calls, which means a difference in defaults can show up in your token counts and timings and look like a difference between the models.

Set effort explicitly in your Claude API requests so you know which level each model is running. Pick a level that the model accepts with the `thinking` setting your code sends.